Auto mode in Claude Code, Anthropic's agentic coding tool, was changed in version 2.1.346 to cover hook scripts. It now checks edits that Claude makes to scripts run by the user's hooks. The Claude Code changelog names two kinds of hook for this check: `PreToolUse` hooks and `PermissionRequest` hooks.